**Q: I called `read_network` in the Claude Messages API browser toolset and got nothing back. That proves the page made no requests, right?**

No, it doesn't. The `read_network` action returns only the requests recorded since the driver attached to the tab and since the last read. If the tab existed before the driver attached, an empty result does not mean the tab had no traffic. Requests from before the previous read also fall outside the window, so a second call covers only what came after it.

When there are entries, you get one line per request, giving its method, URL, status, MIME type and timing. The input type is `BrowserReadNetworkInput`, and its one field is an optional `tab_id`, a string or null.